**Q: Our data model is simple and the only people using the agent would be three data scientists. I suspect Anthropic's full analytics process is more than we need. Fair?**

That is fair, and Anthropic's data team says as much in its June 2026 article on self-service analytics with Claude. It notes that some of its processes may be overkill if, for example, a company doesn't produce much data, has only a few consumers of the output, or has a data model that is likely to remain simple. The condition on simplicity looks forward, so consider how the business's complexity will change. Audience matters too: a system built for data scientists who can recognize an incorrect answer may be more tolerant of errors than one whose audience has no familiarity with the underlying data model.